Plugin marketplace support in the Plugins API covers reading marketplaces and setting an organization marketplace's default installation setting, the organization-wide value for plugins in it that have none of their own. The life cycle of the marketplace is handled elsewhere. Creating a marketplace, connecting it to a repository and deleting it are all done in claude.ai. The Plugins API is offered to Claude Enterprise organizations only.